As a Claude API conversation gets longer, its cache hits build up turn by turn. Marking the newest turn doesn't discard the positions cached on previous requests, which can still be read from. This incremental gain in multi-turn prompt caching comes from earlier breakpoints, the content blocks marked with `cache_control`, continuing to serve as valid read points.